A team choosing where to run an Anthropic vulnerability scan should know which model each option uses. Inside Claude Code, the beta plugin is limited to whatever models the user's Claude Code account has available. For a scan powered by Claude Mythos 5.1, the only place to go is the Claude Security app on Claude.ai.